Instant customer support for ticketing problems is the purpose for which one large North American entertainment company uses Claude. That company is StubHub, whose deployment runs through the Claude Platform. In its case study of the deployment, Anthropic describes StubHub as the world's leading marketplace for live events, a place where people search for tickets to concerts, games and shows anywhere in the world.